Creating, rescheduling or deleting a Zoom meeting, or changing its settings, counts as a deterministic operation in the partner-built Zoom plugin from Anthropic's knowledge-work-plugins repository. The plugin warns Claude against assuming that the current Zoom MCP (Model Context Protocol) tools cover meeting CRUD (create, read, update, delete). Requests of this kind are therefore sent elsewhere: the zoom-mcp skill's "Search and Act" guide directs them to the plugin's rest-api skill, defined in `rest-api/SKILL.md`.